# Design note: one brand baseline for a marketing team using Claude Cowork

**Goal.** Every writer and campaign owner should produce content from the same brand standards, so that review time isn't spent fixing tone.

**Foundation.** The Marketing plugin for Claude supports content creation, campaign planning and performance analysis across marketing channels. Maintaining brand voice consistency is part of its scope, along with tracking competitors and reporting on what's working. This plan depends on the plugin's `/draft-content` skill, and in organizations where an admin manages plugins it may not be available yet.

**Treat the brand guide as a constraint.** Drafting prompts include the instruction "hold our voice and the approved messaging exactly." That wording makes the guidelines binding instead of inspirational. The reviewer's question becomes whether the piece fits, and rewriting for tone drops out of the job.

**Customize the skill.** A plugin skill is only where the work begins. It can be edited to reflect the team's practices and expertise, or a finished task can be saved as a skill of the team's own. Both routes start from a message to Claude:

```
Make what we've done in this task so far into a skill, or edit the /draft-content skill with my feedback.
```

A few minutes of conversation is enough, and the skill runs with those standards from then on.

**Share it.** The customized `/draft-content` holds the team's voice rules, its CTA (call-to-action) library and its standard asset list. Sharing it with teammates gives everyone the same baseline, and reviews can concentrate on the idea behind a piece.